**How can I see how many tokens Claude spent thinking versus the total output? Do I have to count them myself?**

No counting is needed, since a Claude Messages API response reports both under `usage`. In the Python SDK, `response.usage.output_tokens` holds the output token count, and `response.usage.output_tokens_details.thinking_tokens` holds the thinking token count. Anthropic's effort-comparison example checks that the details object exists first and falls back to 0 when it doesn't:

```python
import anthropic

client = anthropic.Anthropic()
response = client.messages.create(
    model="claude-opus-5-6",
    max_tokens=16000,
    output_config={"effort": "medium"},
    messages=[{"role": "user", "content": "Monolith or microservices for 6 engineers?"}],
)

details = response.usage.output_tokens_details
thinking = details.thinking_tokens if details else 0
output = response.usage.output_tokens
```

The `if details else 0` guard keeps the script from reading an attribute of a missing object.